**I assumed the NPI registry only lists individual doctors. Is Claude's NPI Registry connector any use for finding hospitals or pharmacies?**

It covers organizations as well. The registry that Claude's NPI Registry connector searches contains millions of US healthcare providers in two categories of National Provider Identifier (NPI). NPI-1 denotes individual providers, and NPI-2 denotes organizations. Together they include physicians, nurses, therapists, hospitals, clinics and pharmacies, so the individuals are not limited to doctors either. You can ask Claude "Find all general acute care hospitals in New York" to search for organizations, or "Search for nurse practitioners in ZIP code 90210" to search for individuals.